**Lost cache hits when the Claude prompt text has not changed**

Cached message prefixes on the Claude API can become invalid even though the messages were never edited, and cached system prompts and tools can be lost along with them. One explanation is a configuration setting that gets rendered into the prompt itself. In prompt caching, a change to thinking parameters invalidates cached messages this way, whether the change is a mode switch or a new extended-mode budget. A different `output_config.effort` value can do likewise.